Existing sessions are unaffected by later edits to their environment in Claude Managed Agents (beta). The environment is the reusable container configuration, and each existing session holds on to the config it originally had, while changes apply only to new containers. A developer who enables `allow_package_managers` and wants to see the effect should therefore test with a new session. The request that makes this kind of edit is `POST /v1/environments/{id}`.